Accurate click coordinates, and a model that sees exactly the pixels sent to it, are the goals of screenshot sizing in Anthropic's macOS demo of Claude computer use. The computer-use-best-practices quickstart in anthropics/claude-quickstarts achieves both by including a port of the reference resize that the API uses. The code for that port is in the file `computer_use/image.py`.